**`--add-dir` and saved trust in Claude Code**

`--add-dir` passes a directory to a Claude Code session, and that directory's `.claude` settings files can declare plugins and marketplaces. From Claude Code v2.1.319 on, a trust check gates those declarations. Until you save trust for the added directory, its `extraKnownMarketplaces` entries, which say which plugin marketplaces should exist, are skipped. An interactive terminal session additionally skips its `enabledPlugins` entries set to `true`, which say which plugins should be on. `--add-dir` does show a prompt, but answering that prompt doesn't count as saving trust.